One user message carries the whole classification task when a support ticket goes to Claude Haiku 5.5 from Python. In Anthropic's ticket routing example, that message's content is `classification_prompt`, the instructions with the ticket inserted. A constant stores the model ID, `claude-haiku-5-5`, and a client built with the Anthropic Python SDK makes the request through `client.messages.create`:

```python
DEFAULT_MODEL = "claude-haiku-5-5"
client = anthropic.Anthropic()

message = client.messages.create(
    model=DEFAULT_MODEL,
    messages=[{"role": "user", "content": classification_prompt}],
    max_tokens=2048,
    output_config={"effort": "low"},
    stream=False,
)
```